**Does the deployment type matter for Skills on Foundry?**

*We're about to create a Claude deployment in Microsoft Foundry, and a document-generation feature built on Agent Skills is the whole reason for it.*

It matters: Foundry supports Agent Skills only for Hosted on Anthropic deployments, so that's the type you need. With such a deployment, Skills are available through the Messages API with all models. You list each Skill's `type` and `skill_id` in `container.skills` and include the code execution tool, whose container the Skills run in. One endpoint is missing on Foundry: the skill version download, `GET /v1/skills/{skill_id}/versions/{version}/content`, is not supported. Check that nothing in your feature relies on that call before you build.